A language tutoring app creates a record for each learner on Claude Platform on AWS and then requests an enrollment link for that record. Creating the record works, but the link request is denied.

The records are user profiles, and the enrollment route has a dedicated IAM action. The mapping, under the `aws-external-anthropic` prefix, is:

| Route | IAM action |
| --- | --- |
| `POST /v1/user_profiles` | `CreateUserProfile` |
| `GET /v1/user_profiles` | `ListUserProfiles` |
| `GET /v1/user_profiles/{id}` | `GetUserProfile` |
| `POST /v1/user_profiles/{id}` | `UpdateUserProfile` |
| `DELETE /v1/user_profiles/{id}` | `DeleteUserProfile` |
| `POST /v1/user_profiles/{id}/enrollment_url` | `CreateUserProfileEnrollmentUrl` |

Holding `CreateUserProfile` or `UpdateUserProfile` does not authorize the last route, so the app's role needs `CreateUserProfileEnrollmentUrl` added. CloudTrail classifies all six actions as Data events, which are high-volume, data-plane operations.